**The 1,000-workspace ceiling**

One thousand workspaces is the most that can be named individually for a single telemetry destination in the Claude API. An organization that builds up a destination's coverage workspace by workspace, using the Add a Telemetry Destination Workspace endpoint, has room for 1,000 entries and no more. The number is the capacity of the destination's workspace list, the set of workspaces that are covered under `include` or skipped under `exclude`.